**Claude Platform OAuth app with Linked billing: can I try it with a few people first? And can I edit or remove it later?**

Yes to both. An app that uses Linked billing, a feature of Claude Platform OAuth, can have test users added to it, which covers trying it with a few people. You can also publish the app, change it, or delete it. Anthropic covers these four actions for Linked billing in the guide "Test and publish your app." Keep in mind that Claude Platform OAuth is a Beta Service, meaning prerelease software: its endpoints, parameters, and behavior can change during the beta, and it might not be suitable for production use.